**Claude in Chrome availability**

Claude in Chrome is a browser extension that is available to all paid plan users. Getting started with a task such as an analytics metrics pull takes three steps: install the extension, log into the analytics tools, and describe the metrics needed. Claude then navigates the dashboards and compiles a summary that is ready to paste into a team update.